Believing that roles must alternate, the maker of a board-game rules checker inserts a fake assistant reply, "OK," between the tool output and a reminder to ask a stronger model for guidance.

The filler is unnecessary, because consecutive user messages are valid in the Messages API. With the advisor tool (beta, header `advisor-tool-2026-03-01`), which lets an executor model consult an advisor model, the reminder is called a nudge and belongs in its own user message directly after the tool results. In Python:

```python
messages.append({"role": "user", "content": results})     # tool_result blocks
messages.append({"role": "user", "content": NUDGE_TEXT})  # reminder string
```

The alternative shape places the nudge as a sibling block inside the results message. Anthropic's testing on Claude Haiku 4.5 and Sonnet executors found the two equivalent in behavior. The separate message is the recommended form, and it keeps the reminder clearly distinct from what the tools returned.